**Worked example: getting a token for a Zoom Team Chat bot**

A developer is building a Zoom Team Chat bot and nothing else. The OAuth flows guide in the Zoom plugin, part of Anthropic's knowledge-work-plugins repository, directs this case to Client Authorization, also called the Chatbot flow. The guide calls it the simplest flow, because the app just requests a token with its credentials, a Client ID and a Client Secret.

```javascript
const axios = require('axios');
const qs = require('query-string');

const getChatbotToken = async () => {
  const response = await axios.post(
    'https://zoom.us/oauth/token',
    qs.stringify({
      grant_type: 'client_credentials'
    }),
    {
      headers: {
        'Authorization': `Basic ${Buffer.from(
          `${process.env.ZOOM_CLIENT_ID}:${process.env.ZOOM_CLIENT_SECRET}`
        ).toString('base64')}`,
        'Content-Type': 'application/x-www-form-urlencoded'
      }
    }
  );

  return response.data; // { access_token, expires_in, scope, token_type }
};
```

No redirect URI appears in the request. Among Zoom's four flows, the guide marks a redirect URI as required only for User OAuth; Server-to-Server (S2S) OAuth, Device Flow and the Chatbot flow do not need one.

The access token that comes back lasts 1 hour, the same lifetime that the guide gives for all four flows. The Chatbot flow issues no refresh token, so the bot calls `getChatbotToken` again when the old token expires.

For storage, the guide lists Redis, marked ephemeral, for Chatbot tokens and for S2S OAuth tokens. It lists a persistent database for User OAuth and Device Flow tokens.

Two limits apply before the developer commits to this flow. It is restricted to Team Chat bot operations, and its scope is primarily `imchat:bot`.